**Q: A teammate attached our Claude Tag Bundle to Slack months ago and didn't save any IDs from the response. Where can I find the `btgt_` value that the detach call wants?**

Two Claude Tag endpoints in the Claude API return the Bundle Target identifier: Attach Bundle and List Bundle Targets. Since the original Attach Bundle response is gone, call List Bundle Targets and take the `btgt_` identifier from there. Then pass it as `target_id` to the beta Detach Bundle endpoint, `DELETE /v1/organizations/claude_tag/bundles/{bundle_id}/targets/{target_id}`. Substituting the Slack channel's or workspace's identifier is not an option, because `target_id` is never either of those. For future attachments, you can store the identifier that Attach Bundle returns.